**Q: Weird one: Claude API calls work fine from our lab's filtered network, yet I can't get past the Claude Console login. Ideas?**

A blocked browser check is one possible cause. Sign-in to Claude Console and claude.ai loads a check from hCaptcha and can fail if the network blocks it. Anthropic's inbound IP addresses, the ones your network connects to for the API, Console and claude.ai, don't cover hCaptcha's hosts.

Keep `160.79.104.0/23`, `153.61.224.0/22` and `2607:6bc0::/48` allowed for outgoing traffic, and add these hostnames so that the check can load:

```text
hcaptcha.com
*.hcaptcha.com
```

hCaptcha is one example of an outside host. Claude Console and claude.ai load resources from other hosts that Anthropic's inbound addresses don't include.